`field_sources` is the intake-form field that carries provenance for the values in a customer inquiry in Claude for Manufacturing. The plugin's quote-build skill tells Claude to block the quote whenever `field_sources` is absent from the intake form. The skill gives two linked reasons: without provenance the estimator has no way to verify a number against the customer's package, and a quote that rests on an unsourced field is one no one can defend.